# Decision guide: common situations in the Archil EDGAR demo

This guide covers the Archil EDGAR demo in anthropics/claude-quickstarts, where a host polls for managed-agent sessions and runs each one in an Archil sandbox.

**If you want help with setup,** run `claude "help me set up and run this Archil EDGAR demo"` in the demo directory. The manual order is `pip install -r requirements.txt`, `ant apply .`, `cp .env.example .env`, editing `.env`, `set -a; . ./.env; set +a`, `python seed.py` and `./start.sh`.

**If a session dies because `on-work.py` exited non-zero,** do not wait for a retry. The poller stops the work item without re-queuing it. A bad disk ID or expired token are example causes. Review the values in `.env` (`ANTHROPIC_ENVIRONMENT_KEY` from Console -> Environments -> Keys, `ARCHIL_API_KEY`, `ARCHIL_REGION`, `ARCHIL_DISK`, `ARCHIL_MOUNT_TOKEN`, `SEC_USER_AGENT`), fix them, and create a new session.

**If you are sizing concurrency,** count pollers. `start.sh` starts `WORKERS` of them (default 3), and each serves a single session at a time because the CLI stops a work item once `on-work.py` returns.

**If the analyst needs retuning,** edit its file and repeat `ant apply`. A new version of the same agent is published, since `claude-lock.json` remembers which resources the files became. Commit that file in your own project; the quickstarts repository ignores it because each reader creates their own resources.

**If you are choosing a disk,** scope the token to one with nothing else on it. The environment key and mount token are readable by the agent's bash in each sandbox, so only the host is protected, and the Archil API key stays there.

**If the subject is a private company,** insider filings will not cover it, as they apply only to SEC registrants. The Form D data sets (private offerings since 2008, with officers and directors) may, and the agent says what the data cannot show. `seed.py` loads them along with the Financial Statement Data Sets.